**Finding out whose personal account was migrated**

The dependable place to learn which user a personal-account migration concerns, in the Claude Compliance API's activity feed, is the record that opens it. An `account_migration_started` activity always names the user by email address and by tagged ID (for example `user_...`). The closing records, `account_migration_completed` and `account_migration_failed`, give those details only when known, so they can be missing or null there. The two fields that carry this information are `migrated_user_email` and `migrated_user_id`.